**Why browser calls run one after another**

Typing a query usually relies on the click that came before it, and pressing Enter relies on the typing. Dependencies like these are why calls from Claude's browser use tool are executed one at a time, first to last, and not concurrently. Handling only a single call would also leave the others in the turn unanswered. The rule for your browser-driving code, called the executor, is to walk through each `tool_use` block in the Claude API's `response.content` and run it in sequence.